**Our security team's forward proxy drops headers it doesn't recognize. Will that matter when we run setup for a Claude Enterprise MCP tunnel?**

It can, because a forward proxy that removes the `anthropic-beta` header can make the tunnel's setup component fail. Two statuses after `registering certificate` in the setup log point toward it. On a 401, the header is the first thing to check, before you consider the setup token. On a 404 whose message is anything other than `Tunnel not found`, the header is one of two checks; the other is that you're using images that passed release verification. If the proxy is removing the header, configure it to pass `anthropic-beta` through, then run setup again.